**Q: How does the cookbook's instant compaction session for Claude know which messages it has already summarized, and whether another refresh is due?**

`InstantCompactingChatSession`, the Python class in the Claude Cookbook recipe "Session memory compaction," tracks two values alongside its session memory (the background-built summary of the conversation). Both start at zero:

```python
self.last_summarized_index = 0
self.tokens_at_last_update = 0
```

`last_summarized_index` is the index of the last message included in the session memory. `tokens_at_last_update` records the token count at the last memory update, which lets the class check whether enough new tokens have been added to trigger another background update. It subtracts `tokens_at_last_update` from `current_context_window_tokens` and triggers an update when the difference reaches `min_tokens_between_updates`, 2000 by default.